To learn which model powers each Claude Managed Agent on Amazon Bedrock, a client can read the results of the beta List Agents endpoint. A value such as `us.anthropic.claude-sonnet-5-5` appears there nested one level down rather than as a plain string on the agent. It is the `id` inside the `model` object, and in list results that identifier is the object's only content.

```json
"model": {"id": "us.anthropic.claude-sonnet-5-5"}
```